**Decision guide: does the Strand AI connector for Claude fit a project?**

These questions help a research team judge whether Strand AI's connector for Claude, and its first capability, Lattice, suits a piece of work.

**Is the starting material an H&E histology slide?** Lattice works from routine H&E slides, and the connector accepts a whole-slide image as the upload.

**Is the missing information spatial protein data?** What Lattice predicts is spatially resolved protein-marker channels, which Strand AI describes as virtual multiplex immunofluorescence. The available markers can be browsed in Claude, so a team can check whether the ones it needs are offered.

**Is the tissue archival?** Strand AI's listing presents this as the use that Lattice serves. According to the listing, teams can recover spatial proteomics from archival tissue with no additional staining and without using up sample.

**Does the workflow match what the connector does?** In Claude, a researcher can upload a slide, browse samples and markers, get a credit estimate ahead of submission, run an inference job or cancel one, and request cell segmentation.

**Can the team use the output formats?** Results are downloaded as OME-Zarr or OME-TIFF.

**Is the work research on de-identified slides?** A "no" here rules the connector out. De-identification of slides is required, and the connector is for research use only. It is not for clinical or diagnostic procedures.